WebSocket settings on the forward proxy and OAuth on each MCP server go with one specific setup of a Claude Enterprise MCP tunnel. OAuth matters because trust in the proxy's certificate authority (CA), once added to the tunnel client's image, allows the proxy to originate requests to those servers. The setup in question is the TLS inspection choice called "Inspect all connections," meant only for a proxy that you trust with both tunnel tokens.